Automatic sentence splitting is not always the division you want for cited answers. With a meeting transcript, you might prefer each speaker turn to be one citable unit, and with a bulleted list, each bullet. PDF and plain text inputs don't offer this, since the Claude API chunks both into sentences. The format in the citations feature that leaves the boundaries to you, keeping your blocks unchanged, is the custom content document.